**Pinning Claude inference to the US only surcharges output tokens, right? Cached input should be unaffected.**

No, it covers every token category. On Claude 4.6 and later models, requesting US-only inference with `inference_geo: "us"` multiplies input tokens, output tokens, cache writes and cache reads by 1.1x. Global routing, the default, uses standard pricing.

For Claude Opus 5.6, per million tokens, input goes from $4 to $4.40 and output from $20 to $22. A 5-minute cache write goes from $5 to $5.50, and a cache read from $0.20 to $0.22.

Claude Haiku 5.5 has higher prices for prompts over 100,000 tokens, and the 1.1x multiplier applies to those higher prices too. Models earlier than Claude 4.6 don't support `inference_geo` and return a 400 error if a request includes it.